An architecture studio's admin put the renewed certificate on both standby machines for Claude's drawing-archive tools using `mv`, left everything running, and is puzzled that the running service hasn't picked it up.

A running proxy in a Claude Enterprise MCP tunnel doesn't see a file that `mv` or `install` replaced. After each renewal or new certificate authority (CA), update added Docker Compose hosts one at a time, each with these steps:

1. Copy `data/tls.crt` and `data/tls.key` from the first host, the one set up first.
2. Give both files owner `65532` and mode `0600`, and delete any transfer copy.
3. Create both containers again so that the new files load.

The admin missed the third step. He finishes all three on one standby machine before moving to the other, since requests fail once a copy expires.